Tired of an overnight job stalling on approvals, Kwame set `permissionMode: "bypassPermissions"` in his TypeScript Agent SDK script. He reasoned that the sandbox was enabled, so commands would stay contained anyway:

```typescript
options: {
  sandbox: { enabled: true, allowUnsandboxedCommands: true },
  permissionMode: "bypassPermissions"
}
```

That pairing undoes the containment. `allowUnsandboxedCommands` lets the model ask to run a command outside the sandbox by setting `dangerouslyDisableSandbox: true` in the tool input. Combined with `bypassPermissions`, the model can execute such commands autonomously without approval prompts, apart from the actions that no permission mode auto-approves. In effect it can escape sandbox isolation silently, and those commands have full system access.

Deleting the `allowUnsandboxedCommands` line doesn't help, because the default is `true`. Kwame can set it to `false`, or use `permissionMode: "default"` with a `canUseTool` handler that validates the requests it receives.